A presentation-coaching product critiques slide images, and each enterprise customer picks the platform through which it reaches Claude. To be safe, the developer downloads and encodes every slide for every customer, and wonders where that step is truly required.

Claude's vision feature has three image source types: base64 data embedded in the request, a `url` reference, and a `file_id` from the Files API. The base64-only restriction covers three platforms: Amazon Bedrock, Amazon Bedrock (bedrock-runtime), and Claude Models on Google Cloud (Google managed). It is not listed for the Claude API, Claude Platform on AWS, Claude Models on Google Cloud (Anthropic managed), or Microsoft Foundry. Encoding is mandatory only for the first group. On the Claude API, Claude Platform on AWS, and Google Cloud (Anthropic managed), an organization admin can separately turn off URL sources, making such Messages API requests fail with `organization_media_urls_disabled`.